# Design note: Anthropic-hosted or self-hosted for Claude Code cloud sessions

Every Claude Code cloud session runs in a cloud environment, which is either Anthropic-hosted or self-hosted. This note compares the two on the points that affect builds, outbound traffic and git.

| | Anthropic-hosted | Self-hosted |
| :- | :- | :- |
| Machine | A fresh virtual machine (VM) per session, Ubuntu 24.04 on x86_64 | Your own runners |
| Tools | Common toolchains pre-installed, repository cloned | Whatever your runner image provides |
| Outbound traffic | Through an HTTP/HTTPS security proxy | Through your own network boundary |
| Git authentication | Through a dedicated GitHub proxy | Credentials your deployment provides |

**Builds.** The Anthropic-hosted VM doesn't mirror the developer's computer. Its operating system and CPU architecture are the same whether the session was started from a Mac or a phone. For a dependency that ships precompiled binaries, for example a Ruby gem with native extensions or a prebuilt Python wheel, select the x86_64 Linux build.

**Outbound traffic.** The security proxy exists for security and abuse prevention. It guards against malicious requests and applies rate limiting to internet traffic leaving the VM.

**Git.** With Anthropic hosting, all GitHub operations use the GitHub proxy, so real GitHub credentials stay outside the session's VM at any network access level. A self-hosted deployment picks its own approach to git authentication. Minting credentials for each session is one option, and opting in to that same GitHub proxy is another.